**Briefing for maintenance planners: what breakdown-diagnosis hands over**

The breakdown-diagnosis skill in Anthropic's Claude for Manufacturing plugin helps technicians with a stopped machine, and part of its output is addressed to the planner. Everything it produces is a draft, and nothing is written back to a system of record.

*How the diagnosis is built.* Among its inputs is a sensor window spanning a configurable period before the failure, read for excursions, trends and step changes and not only for threshold breaches. A vibration reading that climbs for six hours below its alarm limit is, in the skill's words, "a bearing failing in plain sight." Candidate causes are ranked by likelihood. Each comes with evidence, an expected fix and repair path, and the cheapest, fastest test separating it from the next candidate. The skill credits that test with shortening MTTR (mean time to repair), since a five-minute check can eliminate two of three causes.

*What the planner receives.* Once a diagnosis lands, Claude drafts a specific change to the PM (preventive maintenance) interval or procedure for that asset and that failure mode. The skill's example is a bearing that failed from misalignment at 1,400 hours, where the interval or procedure should probably change. It says this almost never happens today because the person diagnosing does not own the PM schedule, and it treats closing that loop as core behaviour. Without the current PM plan, the draft becomes a recommendation that first asks for today's interval.

*If cost is requested.* The hourly rate comes from `MFG_DOWNTIME_COST_PER_HOUR` if set, otherwise a confirmed plant-profile rate, otherwise a labelled placeholder in that profile. Hours times rate is shown as an internal figure with its source. Absent any rate, Claude gives minutes and hours, names the rate and both ways to set it, and stops. Industry figures are never used.